Ravi, a backend developer at a travel startup, wants to narrow down which of his organization's Claude workspaces send traces to the observability target. He tries to put one workspace on the target's list and gets a 400 response, although both IDs are correct.

The request went to Add a Telemetry Destination Workspace, a beta endpoint of the Claude API that adds a workspace to the list of a telemetry destination (the target that receives spans, or trace records). Ravi's destination has `workspaces.type` set to `all`. A destination of that type doesn't have a list, so there is nothing to add to and the API answers 400.

To change which workspaces such a destination covers, Ravi updates the destination's `workspaces` instead. Adding single workspaces applies to destinations that have a list, of type `include` or `exclude`.